Reading past the first batch of rows by hand, in a shell script that calls Claude Platform's beta `/v1/organizations/analytics/usage` or `/v1/organizations/analytics/cost`, follows a short loop:

1. Send the request and look at `has_more`.
2. If it is true, send the same request again, changing nothing except the addition of `page=<next_page>`.
3. Stop once `has_more` is no longer true.

A refresh of the underlying data can invalidate the cursor in mid-loop. The API signals this with HTTP 410, and the script has to go back to step 1 without a `page` value.